# A conversation about a secret in the session events

Two engineers operate a self-hosted Claude Managed Agents server. One has found something in a session's events.

**Rosa:** Our inventory MCP server returned an error that printed its request headers. One value shows as `[agent token removed]`, but the vault secret is right there in the tool result.

**Dev:** Which field is on the entry?

**Rosa:** `agent_token_header` with an `audience`. That server wants the vault credential as well as the agent identity token, the JWT that names our agent.

**Dev:** Then this is expected. The replacement covers a simple echo of the agent token. A secret stored in a vault isn't removed from a tool result, however plainly it's repeated.

**Rosa:** Would `auth` change that?

**Dev:** `auth` with `type: agent_token` and an `audience` sends the token in place of a vault credential. It fits only if the server can work without the credential. `agent_token_header` is the field for sending both.

**Rosa:** At least the token can't get out.

**Dev:** It can. Under either field, our server doesn't hand it to the model or to the worker that runs the shell and file tools. An MCP server could still write it into a tool result cut into pieces, or encoded some other way, and the replacement wouldn't catch that.

**Rosa:** Who would see it?

**Dev:** The model reads the result. So can anybody able to read the session's events, and that includes the worker.

**Rosa:** I'll ask the inventory team to stop printing headers in their errors.